Rafael, an office manager at a construction firm, suspects that Slack channels from finished building jobs are still part of the company's Claude setup. He asks a developer for a script that shows every entry and removes the ones he picks.

Two beta methods of Claude Tag's Slack channel resource in the Anthropic Python SDK do the job. `client.beta.organization.claude_tag.slack_channels.list(**params)` sends GET /v1/organizations/claude_tag/slack_channels and returns `SyncPageCursor[BetaClaudeTagSlackChannel]`. For each entry that Rafael chooses, `client.beta.organization.claude_tag.slack_channels.delete(id)` sends DELETE /v1/organizations/claude_tag/slack_channels/{id}.

```python
def show_channels(client, **params):
    return client.beta.organization.claude_tag.slack_channels.list(**params)

def remove_channel(client, id):
    return client.beta.organization.claude_tag.slack_channels.delete(id)
```

The deletion takes only `id` and returns `BetaClaudeTagDeletedSlackChannel`, a different type from the `BetaClaudeTagSlackChannel` items in the list.